**A teammate spent yesterday working in the Claude Console for our Claude Platform on AWS organization, and some of that activity is missing from AWS CloudTrail. Is our trail broken?**

Probably not. CloudTrail sees a request only when it passes through the AWS gateway, and it can capture every Claude Platform on AWS request that takes that route. Some Claude Console pages don't go through the gateway. Their requests reach Anthropic directly, and CloudTrail has no way to capture them, however the trail is configured.

Start by checking whether the Console page your teammate used goes through the AWS gateway. If it does, find out whether the operation counts as a Data event, since CloudTrail logs those only after you explicitly configure data event logging.